**Q: I assumed everything in Claude Managed Agents needs the `managed-agents-2026-04-01` header, so I add it to every request. Now my memory store calls fail with a 400. What's wrong?**

Memory store requests are an exception to that assumption. Memory stores, the public beta feature that persists text documents across sessions, use their own beta header, `agent-memory-2026-07-22`. Sending both headers on a memory store request returns a 400. The SDK already sets `agent-memory-2026-07-22` on all `client.beta.memory_stores.*` calls (the Python spelling), so your added header creates the conflict. Remove `managed-agents-2026-04-01` from those calls.

The header still has a role around memory. Attaching a store to a session is a session call, not a memory store call, and it continues to use `managed-agents-2026-04-01`.